**Why not to restart only the proxy after editing `config/`**

Open calls can be cut if only the proxy of a Claude Enterprise MCP tunnel on Docker Compose is restarted. So after editing files in `config/`, an operator stops the tunnel client, brings up fresh `mcp-proxy` and `tunnel-client` containers as a pair, waits five seconds and prints the proxy's log. One chained command, issued from the deployment directory and built around `--force-recreate`, does all of it:

```bash
docker compose stop tunnel-client &&
  docker compose up -d --force-recreate mcp-proxy tunnel-client &&
  sleep 5 && docker compose logs mcp-proxy
```